**Where project status comes from and where it lands in Slack**

When a project lead wants Claude to report on a project in Slack, the information comes from two places: the history of the project channel and any connected trackers. The answer goes to one place, the thread where the request was made, which shows Claude's progress and then the result. Starting the process takes only a prompt pasted as a Slack message in the project channel. This message-in, thread-out pattern is how Claude Tag handles project tracking.